**Q: My nf-core/atacseq sample has TSS enrichment of 7 and FRiP of 20%. I read that as good on the first and merely acceptable on the second. Have I got that right?**

Yes, going by the bio-research plugin's reference for nf-core/atacseq 2.1.2, which rates ATAC-seq signal quality with these two metrics. For TSS enrichment, a value above 6 is good, 4-6 is acceptable and below 4 is poor, so 7 is good. FRiP is given as a percentage: above 30% is good, 15-30% is acceptable and below 15% is poor, which places 20% in the acceptable band.

Look at fragment sizes as well. The reference says they should show nucleosomal periodicity, at about 50 bp for nucleosome-free fragments and about 200 bp for mono-nucleosome fragments.